Creating invites with `POST /v1/organizations/invites` is metered apart from the rest of the Admin API. For a Claude Enterprise organization, this endpoint allows 1,200 requests per hour, and those calls are not counted against the limit of 100 requests per minute per organization that the other Admin API endpoints share. A request that exceeds either limit is answered with 429 Too Many Requests.